**Screen reader mode in Claude Code**

Screen reader mode is an opt-in feature of the Claude Code command-line interface (CLI). When it is on, Claude Code renders its interface as plain text. The mode is built for people who use a screen reader, and it lets them follow what Claude is doing without a terminal layout getting in the way. Because it is opt-in, the user has to turn it on, which can be done with a flag, an environment variable or a setting.